**Welcome note for a contractor joining a Ruby project on Claude Managed Agents**

Hi Dana,

Here is what you need before Monday. Our service talks to Claude Managed Agents, where a stored agent configuration is run in sessions, through Anthropic's Ruby SDK. The SDK ships as the `anthropic` gem, and the Managed Agents calls sit under `client.beta`.

```bash
gem install anthropic
```

```ruby
require "anthropic"

client = Anthropic::Client.new
```

That constructor has no arguments on purpose. Called this way, the client looks to your environment for credentials, and any of three will do: an `ANTHROPIC_API_KEY` variable, an `ANTHROPIC_AUTH_TOKEN` variable, or a profile that you create with the Anthropic CLI command `ant auth login`. If you choose the profile, be aware that the Ruby client never renews that sign-in, through at least gem 2.22.0.

You will also see `Anthropic::Client.new(api_key: "your-api-key")` in examples. Save that keyword for code that has to inject one particular key. On your own machine, let the environment supply credentials and keep keys out of the source.

Since you come from another language's SDK, expect some names to differ. The system prompt keyword is `system_:` and the send method is `send_(`. Ruby already has `Kernel#system` and `Kernel#send`, and the trailing underscore stops the SDK from shadowing them. Write the underscored spelling everywhere in Managed Agents code.

Those two names show why guessing is risky. A cURL request body or the SDK that you used before is no reliable guide to a Ruby class, method, namespace or field name. When you need one that our code doesn't already use, look it up in the Ruby SDK repository or on the relevant docs page.

See you Monday,
Marek